**Q: Quick check: which field confirms that the fallback credit went through on a Claude SDK retry?**

Read `usage.fallback_credit`, and read it on a non-streaming response:

```
usage.fallback_credit
```

This applies to client-side fallback, the beta SDK middleware that retries a refused request on the models that you list. The field sits in the response's usage data and is the place to verify that the credit applied to the retry. If your application normally streams, make the check with a request that has streaming turned off.

The field answers the credit question. To find out which models ran, look at the response's `model` field and its `fallback` blocks.